**Where DNS or `.well-known` proof is needed for an MCP server**

A developer preparing to prove ownership of a domain through DNS or `.well-known` is meeting a rule of the open MCP Registry, and that rule applies there alone. Listing the same MCP server in the catalog that serves claude.ai, Claude Desktop, Claude Mobile, Claude Code, and Cowork involves no such proof. The catalog without the domain-ownership requirement is Anthropic's Connectors Directory.